Lena is chasing a failing test in a museum's booking app. She keeps the test runner open on her desktop and repeats the same loop: run the file, wait, read the logs, look at the page, run it again. She would like Claude to operate that live session.

The `cypress-tap` skill in the Cypress plugin for Claude drives a Cypress open-mode session through this command:

```
cypress tap
```

With it, Claude can run and rerun specs (test files) and wait for fresh results. It can inspect the reporter and command logs, and it can query or rewind the app under test, for example through the DOM, the browser's structure of the page. Lena can ask Claude to rerun the failing spec, read the command log once new results arrive, and rewind the booking app to examine its DOM.